`drop_block` must be chosen by the caller; without it, the Claude API answers a mismatched `thinking` block with a 400 error when it enforces the preserved-thinking check. With it, the API discards the block instead of failing the request. The option repairs nothing. On preserved-thinking models such as Claude Fable 5.2, the edit that caused the mismatch remains, and a visible failure has been exchanged for the silent loss of that reasoning.